Three tickets reach Nadia's help desk in one morning: "Jira has vanished," "one Slack action is gray," and "there's a padlock next to my Drive tool." All come from members with the "Custom" role in a Claude Enterprise organization, and each symptom matches a different connector restriction.

A connector that is blocked for the member's role doesn't appear in their connector menu, which explains the missing Jira.

A blocked tool on a visible connector is grayed out in connector settings, with the message "This tool is not enabled for your role. Contact your administrator."

A tool capped at "Always ask" shows a lock icon and still works. Its personal approval menu offers only "Needs approval" and "Blocked," and Claude asks before each call in chats and in tasks the member starts.

Nadia can tell the third person that nothing is broken, and route the first two to an administrator.